**Q: I keep seeing "QSS" in the Zoom plugin for Claude. What is it, and who is it for?**

QSS stands for Quality of Service Subscription, a Zoom offering for monitoring meeting quality. The QSS monitoring use case in the partner-built Zoom plugin for Claude, found in Anthropic's knowledge-work-plugins repository on GitHub, describes it as providing near real-time QoS (quality of service) telemetry for three Zoom products: Meetings, Webinars and Phone. The audience that the plugin names is IT teams. With the telemetry they can monitor network quality, diagnose issues and track performance at scale. The plugin's wording is "near real-time", and it puts delivery at about one event per minute per participant.